**Q: My cost report from `GET /v1/organizations/analytics/cost` seems cut off. How do I get the remaining rows?**

The Claude API's beta Get Cost By Dimension endpoint splits long results into pages. When a response has `has_more` set to true, its `next_page` field holds an opaque cursor, meaning a string you pass back as is without interpreting it. Send that value as the `page` query parameter on the next request, and leave every other query parameter exactly as it was on the first call, including `starting_at`, your filters and `group_by[]`. Repeat until `has_more` is false, at which point `next_page` is null. If a cursor expires because the underlying data refreshed, the request returns HTTP 410 and you restart from the first page.